The "council of agents" is the review step for code written by Herogen, Delivery Hero's autonomous software delivery agent. It includes both Claude and Gemini, which review the code from different perspectives before a human does a final check. According to the Claude case study on Delivery Hero, the use of multiple models for review is intentional, because it reduces the chance that blind spots in any single model's training data slip through.